# Four misconceptions when upgrading an agent from Claude Opus 4.6 or 4.7

Developers moving Messages API agents to Claude Opus 5.6 may bring these assumptions along.

**"Long context still takes a beta header."** It doesn't. The full 1M token context window of Claude Opus 5.6 is available without one. If your Claude Opus 4.6 or Claude Opus 4.7 code sends a header for that purpose, delete it.

**"So there's no beta header worth sending."** One recommended feature needs a header. A task budget tells Claude Opus 5.6 how many tokens it has to finish an entire agentic loop. The feature is in beta and requires `task-budgets-2026-03-13`. Trying it is recommended for applications that come from Claude Opus 4.8, 4.7, 4.6, 4.5, or 4.1.

**"The effort level we picked earlier is still the right one."** An effort level's name doesn't stand for a fixed amount of thinking across models. Treat the choice as open again: set `medium` as the starting point, test a few levels, and compare them on quality, cost, and latency using tasks from your own application.

**"The tool loop can add a note next to the tool results."** This fails for one kind of response. When the model calls server tools and client tools together in a single response, your reply must contain `tool_result` blocks and nothing else. Adding another kind of block makes the request return a 400 error. Claude Opus 5.6 issues such combined calls more often than Claude Opus 5.5, so look for any code path that appends text to a reply of tool results.